Phase 4 is the last of the four phases in `launch-your-agent`, a Claude Code skill for building on Claude Managed Agents. Its finale is a scheduled deployment, which runs the agent on a cron schedule, but only when the use case is actually recurring. CLAUDE.md in the anthropics/launch-your-agent repository tells the skill: "don't schedule one-off or event-driven agents just to have a finale".